**When your own usage tier's monthly cap blocks linked billing requests**

Apps that bill customers through Claude Platform linked billing (beta) can still hit a limit on their own side. If your organization reaches its usage tier's monthly spend cap, retries fail, and switching the request so that you pay fails too. Contacting the customer achieves nothing, since their cap for your app isn't involved. Two things clear it: a higher monthly cap, which you request, or the start of the next month in UTC. The Claude API reports this state as 429 `enforced_spend_limit_reached`.